**Phone number plan info in Zoom's Number Management API: which endpoint?**

Send a GET to `/number_management/plan`. The Zoom plugin's Number Management reference, kept in Anthropic's `anthropics/knowledge-work-plugins` repository, summarizes it as "List phone number plan information" and gives its operation ID as `Listphonenumberplaninformation`. It is the only operation under the Phone Plan tag, which makes that tag the smallest of the API's six. With the base URL attached, the request is:

```
GET https://api.zoom.us/v2/number_management/plan
```

The reference lists no POST, PATCH or DELETE method for this path.